**Q: What's the order of operations for decommissioning a Claude Enterprise MCP tunnel, and who does what?**

There are four steps, and each one has to be complete before you begin the next:

1. Remove the custom connectors that point at the tunnel domain.
2. Stop the tunnel stack, the software running on your cluster or host.
3. Archive the tunnel.
4. Delete the stored credentials.

The work splits between two roles. Someone with the Owner or Primary Owner role handles the parts in claude.ai, which are the connector removal and the archiving. You run the commands for stopping the stack and deleting credentials. Those commands have to be run for every install of the stack, each time with the cluster context, name, and directory that belong to that particular install.